**On-call runbook: triaging an ended workflow run**

Scope: dynamic workflow runs in Claude Managed Agents (beta). Start from the `workflow_run.status_ended` event, which is always a run's last status event.

**Step 1. Read `result.type` before any other field.** The event has no top-level `error`, and `result.error` exists only when `result.type` is `error`.

- `completed`: the workflow finished.
- `stopped`: either the agent stopped the run or the session was archived. The event doesn't say which.
- `error`: the run couldn't finish. Go to step 2.
- Anything else: the set can grow, so record a run that ended some other way.

**Step 2. Read `result.error.type`.**

| Value | Meaning |
|---|---|
| `timeout_error` | The run's lifetime passed |
| `thread_limit_error` | The run went over its thread limit |
| `program_error` | The workflow failed |
| `unknown_error` | The server couldn't continue the run, the run exceeded one of the server's further limits on a workflow, or the session terminated on an unrecoverable error |
| unrecognized | Generic failure; `result.type` is still `"error"` |

**Step 3. Copy `result.error.message` into the ticket.** It is a short server-written sentence with no content from the run, so it is safe to log.

**Step 4. For `program_error`, don't blame the workflow's code yet.** The type covers failed code, a broken workflow rule that is not a limit, and a failure on one of the run's threads (or in creating one) that the workflow let end the run. A model, MCP server or credential failure is reported as `session.error` on the failing thread's stream and doesn't end a run by itself, but it can produce `program_error` through a failed thread. Read the run's threads for `session.error` before assigning the ticket.